To supply a large language model (LLM) with an index of the Claude Platform documentation, a developer can point it to https://platform.claude.com/llms.txt. The content at that address indexes the documentation in a form optimized for LLMs. This index is known by its file name, llms.txt.